**Q: Everyone tells me fine-tuning is the serious option and prompting is a stopgap. I want Claude to answer from our internal documents. Does prompting win on anything?**

It wins on two points, according to the Claude Cookbook's guide to retrieval augmented generation (RAG), published July 2, 2024. First, prompt engineering is more effective than fine-tuning at helping a model understand and use external content such as retrieved documents. That bears directly on your case, since RAG lets Claude draw on internal knowledge bases to answer domain-specific questions. Second, prompt engineering preserves the model's general knowledge. Fine-tuning risks catastrophic forgetting, in which the model loses general knowledge and capabilities that it had before.